Eight common choices shape a research project: which system to work in (organism, cell type, tissue or molecule), what biological phenomenon forms the question, which tool or method to use, what application to aim for, what output the results will take, who the collaborators are, how fast the timeline runs, and what resources are available or necessary. These choices are called project parameters in the Parameter Fixation Strategy, which belongs to the scientific-problem-selection skill of Anthropic's Bio-Research plugin.